Two people on Noor's support team have asked for the same week off, and she is also unsure how many days each of them has left. The company keeps its leave records in Remote.

The Remote.com plugin for Claude handles this through its `remote-time-off-workflow` skill. It submits, approves, declines or cancels time-off requests, checks leave balances and manages public holidays in Remote. The skill is meant for when a user mentions PTO (paid time off), vacation, sick days, leave or days off, so Noor's everyday wording matches what it is for. From Claude Code she can check both balances first and then approve or decline each request. Submitting or cancelling a request falls under the same skill.